Rendered trail maps from a hiking app sit in the one session volume that must be deleted to rescue a full disk. The developer tries to pull them out through a container, and the copy fails.

That failure is expected on a Docker Compose deployment of self-hosted Claude Managed Agents: with the disk full, copying through a container doesn't work. On Linux, after stopping the session's container, copy the files directly to a different disk:

```bash
(umask 077 && sudo tar \
  -C "$(docker volume inspect -f '{{.Mountpoint}}' <volume-name>)" \
  -cf - . > <file-on-another-disk>)
```

The volume's name follows the pattern `<project>-ws-<session-id>`. This copy is optional, but it has to happen before `docker volume rm`, which deletes the files permanently. Check and unpack the copy afterward.